Running sessions and defining agents are treated as separate jobs in the recommended Claude Managed Agents setup. Application code, for example a TypeScript backend using `@anthropic-ai/sdk`, handles sessions and refers to its agent by a stored ID; this part is the data plane. Creating or updating the agents and environments that those sessions rely on is the control plane, and the application leaves it alone. That responsibility falls to the `ant` CLI.